A Client ID and a Client Secret, created in Monta Hub, are what a user needs before Claude can work with Monta's EV charging data. Together these two values form the Monta API credentials. They are a stated requirement of the Monta plugin in the Claude marketplace, whose listing also tells users to run `/monta:setup` after installing it.